The follow-up call in a hiking trail app's guidebook generator is assembled by a different function from the first call, with a rewritten prompt and its own settings. The developer assumed that a continuation needs new instructions.

In Resumable Messages, the Claude API beta for continuing a paused turn with a token, a resuming request repeats the original one. Only the fields that are allowed to change may differ. In this Python SDK call, `model`, `max_tokens` and `betas` match the first request. `messages` now ends with an `assistant` message holding the paused response's complete blocks (it stays as it was if none is complete), and `resumption` is that response's `stop_details.resumption`:

```python
with client.beta.messages.stream(
    model="claude-opus-5-6",
    max_tokens=32768,
    messages=messages,
    resumption={"type": "enabled", "token": resumption.token},
    betas=["resumption-2026-10-08"],
) as stream:
    resumed = stream.get_final_message()
```

Building both calls from one set of shared arguments keeps them aligned.